An agent generated with Claude for a Claude Code plugin should always pass two checks, according to the AI-Assisted Agent Generation Template in plugin-dev (anthropics/claude-plugins-official). One is whether triggering works, which the author tests by trying realistic invocation phrasings. The other is whether the agent file's structure is valid, and for that the author passes the file's path to the validation script, `validate-agent.sh`:

```bash
./scripts/validate-agent.sh agents/your-agent.md
```